`read:claude_tag` and `write:claude_tag` are the Enterprise Admin API key scopes for the Claude Tag API. Claude Tag is Claude working as a teammate in Slack, and a Bundle is a named set of access it can use there. `read:claude_tag` reads Claude Tag's Slack settings and Bundles. `write:claude_tag` sets up and removes channels, changes settings, attaches and detaches Bundles, and changes a Bundle's instructions, repositories, plugins, credentials and domains.